# Data Sources in Anthropic's Product Management Plugin

Anthropic's product-management plugin, published in the knowledge-work-plugins repository on GitHub, is designed primarily for Cowork, Anthropic's agentic desktop application, and also works in Claude Code. It covers feature specs, roadmaps, stakeholder communication, research synthesis, competitor analysis and metrics tracking. To supply context for this work, the plugin ships with a set of MCP connections, which are connectors that link Claude to outside tools.

The plugin's README groups the included connections into seven categories: chat, project tracker, knowledge base, design, product analytics, user feedback and meeting transcription. Each category names one or more products and states the kind of context they supply.

Two of the categories line up with the README's advice on setup, which reads: "Connect your project management and communication tools for the best experience." Chat is served by a single connection, Slack, which provides team context and stakeholder threads. The project tracker category is the largest of the seven and holds five connections: Linear, Asana, monday.com, ClickUp and Atlassian. Their stated purposes are roadmap integration, ticket context and status tracking.

The connections are recommended, and the README also gives a fallback for their absence: "Without them, provide context manually." A product manager who has linked neither Slack nor a tracker such as Linear therefore supplies the relevant background by hand.